**Surviving failed requests on a shaky connection**

Ingrid does field research and uses Claude Code over an unreliable link. Requests fail in bursts, and she would like Claude Code to try a few more times before giving up. She also leaves a job running overnight with nobody watching it.

For the daytime problem, `CLAUDE_CODE_MAX_RETRIES` overrides how many times Claude Code retries failed API requests. The default is 10, and the value is capped at 15 as of v2.1.186. Retrying can still stop earlier on `529` overloaded errors.

```bash
export CLAUDE_CODE_MAX_RETRIES="15"
claude
```

The overnight job calls for a different variable. Unattended sessions that need to wait through longer outages should set `CLAUDE_CODE_RETRY_WATCHDOG` instead. As of Claude Code v2.1.199, that variable raises the default retry count and removes the cap.